Beatriz, a technical writer, uses Claude Code inside VS Code. She reviews suggested edits by keyboard, opens sessions from links that carry very long instructions, and installs plugins often. Three changes to the VS Code extension in Claude Code 2.1.337 affect her.

For proposed diffs, saving one accepts the edit, with no click in it first. Beatriz only has to save.

For links, `vscode://anthropic.claude-code/open` links accept prompts over 5,000 characters again, so her long instructions go through.

For plugins, an install asks only for required options that have no default. An optional setting, or a required one that has a default, produces no question. After she saves the options, no restart banner appears.